The Claude Cowork built-in browser is separate from the user's own browser. It is part of the Claude Desktop app and opens in a side panel next to a Cowork task. Because the two are separate, Claude doesn't see the logins saved in the user's regular browser unless the user chooses to import them. That import is done with the "Import cookies" button, which lets the user pick logins site by site.